A Claude Code session on a self-hosted runner can go idle while processes it started are still running on the host. To keep such an idle session while the host reports those leftover processes, Claude Code 2.1.311 gave `self-hosted-runner` a pair of new command-line options, named `--hold-idle-file` and `--max-hold-min`.